A dashboard built by an intern claims that one developer's Claude Code cap was raised to $20,000. The team lead who made the change typed in $200.

The dashboard misread a unit. It draws on the Compliance API activity feed, `GET /v1/compliance/activities`, where `workspace_member_spend_limit_updated` records that the amount of a per-member Claude Code spend limit was updated. The new threshold is in `new_limit_usd`, and despite the name, that number is in USD cents. A value of 20000 means $200, so the intern must divide by 100 before displaying dollars.

The field is optional and can be null, which the division has to allow for. To label each change, the dashboard can use the activity's other optional fields: `account_id`, `spend_limit_id` and `workspace_id`.